**Your own authorization service and the `roles` setting**

Your own authorization service can replace the built-in roles of a self-hosted Claude Managed Agents server. When it does, the server doesn't read `roles`, the issuer entry's group-to-role mapping. That matters with identity providers such as Google or GitHub Actions, which use one issuer URL for all customers: outsiders can get tokens for your audience, and your service must refuse them.